**Text to stdout, early stops to stderr in a Rust batch reader**

A message that was refused or cut off can still arrive as a successful result from Claude's Message Batches API. One way to separate those cases in Rust is to print text only for messages that ended their turn and to log every other stop reason as a diagnostic, prefixed with `id`, the request's `custom_id`. The Anthropic Rust SDK expresses this as a match on `result.message.stop_reason` nested in the `MessageBatchResult::Succeeded` arm.

```rust
MessageBatchResult::Succeeded(result) => match &result.message.stop_reason {
    Some(StopReason::EndTurn) => println!("[{id}] {}", result.message.text()),
    other => eprintln!("[{id}] Stopped: {other:?}"),
},
```